**One condition that screens out every unusable stop**

Listing each bad stop reason is unnecessary in Python code that reads Claude API structured outputs. Accept the single good one and report the rest. That covers a schema mismatch (`schema_enforcement_failed`, on models later than Claude 5.5) along with any other stop whose output might not match:

```python
import json
import anthropic

client = anthropic.Anthropic()

schema = {
    "type": "object",
    "properties": {"product": {"type": "string"}},
    "required": ["product"],
    "additionalProperties": False,
}

response = client.messages.create(
    model="claude-opus-5-6",
    max_tokens=1024,
    messages=[{"role": "user", "content": "Extract the product: My kettle broke."}],
    output_config={"format": {"type": "json_schema", "schema": schema}},
)

if response.stop_reason == "end_turn":
    texts = [block.text for block in response.content if block.type == "text"]
    print(json.loads(texts[-1])["product"])
else:
    print(f"No usable output: {response.stop_reason}")
```

`json.loads` touches the final `text` block only when `response.stop_reason` equals `"end_turn"`.